The claude-automation-recommender skill tells Claude to recommend installing Claude Code plugins in four cases. The first is a user who wants to install Claude Code automations from Anthropic's official repository or another shared marketplace. The second is a user who needs multiple related capabilities. The remaining two are a team that wants standardized workflows and a first-time Claude Code setup.